Lucía oversees five taquerías under one brand. Some days she needs detail on one restaurant's Google listing, such as its photos or ratings. Other days she wants to compare food orders across all five. She wonders which part of her Claude plugin covers each need.

The Windsor.ai for Local Business plugin in the Claude marketplace has two relevant skills. `google-business-profile` covers Google Business Profile through Windsor.ai: location views, clicks, calls, direction requests, search keywords, reviews and ratings, local posts and photos. `local-business-insights` reports on local businesses and multi-location brands, and its reporting includes bookings and food orders per location. Lucía's questions about ratings, posts and photos fall under `google-business-profile`, while the comparison of food orders by restaurant falls under `local-business-insights`.